`gotchas.md` is a reference file of the business-pulse skill in Anthropic's small-business plugin, found at `small-business/skills/business-pulse/reference/gotchas.md` in the anthropics/knowledge-work-plugins GitHub repository. It lists four known failure modes for the skill, each shown as a pair of Good and Bad examples. The four are QuickBooks returning an unexpected state, a Gmail auth failure mid-pulse (partway through the business briefing the skill produces), asking permission before pulling data, and writing to Slack without explicit confirmation from the owner.